Priya, an event coordinator, is laying out a poster for a harvest dinner and cannot decide which of two warm colors should draw the eye first and which should play a supporting part. She is working from Golden Hour, a theme in the theme-factory skill of Anthropic's anthropics/skills repository, and the theme already settles the question.

Golden Hour gives Mustard Yellow, `#f4a900`, the role of bold primary accent. Terracotta, `#c1666b`, is the warm secondary color. The order matters for her layout: the yellow is the lead accent and the terracotta stands second to it.

Priya therefore uses `#f4a900` for the element she most wants noticed, the event date, and keeps `#c1666b` for secondary touches such as dividers, following the roles listed in `skills/theme-factory/themes/golden-hour.md`.